**Getting an owned Slack workspace into Claude Tag's records**

An organization can own a Slack workspace that has no Claude Tag settings record and therefore no API ID. Two events create the record. One is Claude being used in the workspace for the first time. The other is an API call aimed at a channel inside it. The Claude Tag API (beta, Claude Enterprise only) offers no call for removing a workspace and just one that sets a workspace up, which is Set Up Slack Channel.